If the UI of a Zoom Meeting SDK app on Windows loads but the user cannot join the meeting, the suspects are a wrong role field, a wrong ZAK (the credential used in host start flows), a wrong password field, or invalid meeting data. This diagnosis is one of three branches in the "Fast Decision Tree" of the "Meeting SDK Windows 5-Minute Preflight Runbook", which ships in the partner-built Zoom plugin for Claude.